Skills give Claude a way to load task-specific instructions when a task calls for them. Each skill has YAML frontmatter, a short description that is pre-loaded into the context window as an overview of the skill's contents. The full skill can be progressively disclosed by Claude calling a read file tool. Anthropic's April 2026 agent harness article presents skills as the answer to pre-loading system prompts with instructions, which it says does not scale across many tasks: every added token depletes Claude's attention budget, and pre-loading rarely used instructions is wasteful.